Hannah leads a student society and wants members to work through AI Fluency for students, the Claude Academy course, over three weekly meetings. She needs to know how the material divides before she prints a schedule.

The course splits evenly into three parts of 2 lessons each, so one part per meeting works:

1. "Introduction and AI Fluency Framework" summarizes the four Ds (Delegation, Description, Discernment, and Diligence) as they apply to student contexts.
2. "AI Fluency Framework applications for students" applies that 4D framework to learning and career planning.
3. "Conclusion & badge" has learners develop personal commitments for responsible AI collaboration and for maintaining agency.

That makes six lessons in all. Hannah can assign two lessons per meeting and use each part's theme as the discussion topic for that week.